**Claude Tag DM sessions for members without a Claude account**

A Claude Tag DM session for a Slack member who hasn't connected a Claude account runs as Claude's own identity, the way a channel session does. Its access comes from bundles, the admin-configured sets of credentials, domain entries, repository grants, and plugins. The session reaches the same bundles as a channel that the member creates in that workspace. It has no personal connectors, because the member has no Claude account.